Four difficult support messages each need their own qualities. An escalation reply should be composed and confident, take ownership and present a plan, a tone labeled Executive. An outage notice should be immediate, transparent, actionable and reassuring (Urgent). Bad news should be direct, empathetic, respectful and oriented toward a solution (Candid). A delayed delivery should be explained in an honest, apologetic, specific and action-oriented way (Accountable). The labels belong to the tone spectrum of `/draft-response`, a skill in Anthropic's customer-support plugin.